**What `low` effort is for**

`low` is the effort level suited to simple or speed-sensitive tasks in the Claude API. Effort controls how many tokens Claude spends on a response, and at `low` both response time and cost can fall significantly. The trade is some capability. This Python SDK request applies it to an easy prompt on Claude Sonnet 5:

```python
import anthropic

client = anthropic.Anthropic()

response = client.messages.create(
    model="claude-sonnet-5",
    max_tokens=4096,
    messages=[{"role": "user", "content": "Suggest a title for a post about houseplants"}],
    output_config={"effort": "low"},
)
```